"Delete refused by organization settings" is a Claude Compliance API 403 case that is unrelated to key scopes. It can occur on project deletes and file deletes when the project belongs to the new projects experience. The response usually carries an error code; the Compliance API places such codes in `error.details.error_code`. A 403 on these deletes therefore does not always mean that the key lacks a scope.